**Matching a Payment Question to a Tool in Paytm Payment Gateway**

The Claude marketplace listing for Paytm Payment Gateway says that users can look up transactions, search payment links, track refunds, review settlement status and reconcile payments by talking with Claude. According to the listing, this needs no switching between dashboards and no API calls. This guide sorts the listing's tools by the subject in their names.

**If the question is about orders,** three tools carry that subject: `fetch_all_orders`, `fetch_order_status` and `fetch_order_by_transaction_id`.

**When a payment link is involved,** the relevant pair is `fetch_payment_links` and `fetch_transactions_by_link_id`. Searching payment links is one of the tasks that the listing names.

**For refunds,** Paytm Payment Gateway has `fetch_refund_status` and `fetch_refunds`. The listing includes refund tracking among the things a user can do in conversation.

**Questions about settlements** correspond to `fetch_settlement_orders` and `fetch_settlements_by_date`. The second name is the only one in the set that mentions a date.

**If none of those four subjects fits,** three tools remain, each on a subject of its own: `fetch_payment_options`, `fetch_card_bin_details` and `fetch_subscription_status`.

One name can mislead when sorting: `fetch_settlement_orders` contains the word "orders" but belongs with the settlement tools.